`POST https://api.anthropic.com/v1/messages` is the Claude Messages API endpoint that generates the next message in a conversation. The curl call below sends three headers (content type, API version and a bearer token), passes `--max-time 600`, and asks `claude-opus-5-5` for at most 1024 tokens with streaming off, a system prompt and adaptive thinking.

```bash
curl https://api.anthropic.com/v1/messages \
    -H 'Content-Type: application/json' \
    -H 'anthropic-version: 2026-10-21' \
    -H "Authorization: Bearer $ANTHROPIC_API_KEY" \
    --max-time 600 \
    -d '{
          "max_tokens": 1024,
          "messages": [
            {
              "content": "Hello, world",
              "role": "user"
            }
          ],
          "model": "claude-opus-5-5",
          "stream": false,
          "system": [
            {
              "text": "Today'\''s date is 2024-06-01.",
              "type": "text"
            }
          ],
          "thinking": {
            "type": "adaptive"
          }
        }'
```